# Decision guide: where did this Connector come from?

A Claude Enterprise organization can acquire a Connector, meaning a remote MCP server made available to its members, from the claude.ai connector directory, by entering a custom URL, by approving a Connector Request, or through Anthropic. The beta Connectors API's List Connectors endpoint (`GET /v1/organizations/connectors`) returns fields that describe the origin. The right field depends on the question.

**Was it added from a directory listing?** Read `installation_source`. The value `directory` means yes, and `directory_connector` holds that listing. Any other origin gives `custom`, and `directory_connector` is null for a custom connector.

**When was it added?** Read `created_at`. Record the `mcpsrv_`-prefixed `id` too, since `name` is null when it cannot currently be read.

**Who added it?** Read `created_by` and branch on its `type`:

- **`user_actor`:** A member added it. Expect `name` and `email_address` to be null if that person has since left the organization or deleted their account.
- **`api_actor`:** An Admin API key added it, and `api_key_id` (prefix `apikey_`) identifies the key.
- **`system_actor`:** An automated Anthropic process added it, with no member or API key involved.
- **null:** The creator is unknown. This happens when the connector sits at the URL of one of Anthropic's default connectors and was added before 2026-07-01 UTC, when either Anthropic or a member may have added it. Rarely, it happens because the adding account no longer exists.

**Which Anthropic process was it?** For a `system_actor`, read `service`, which is always set on a Connector. The value `default-connectors` is the process that adds an organization's default connectors. The value `connector-migration` is the process that turned earlier Google integrations (Gmail, Google Calendar, Google Drive) into connectors.